A `take_screenshot` tool built with `betaZodTool`, a beta helper of the Anthropic TypeScript SDK, shows that `run` can be async and can give the model an image. The tool accepts a `url` string described by a Zod schema and returns an array with one base64 PNG image block. `takeScreenshot` stands for the application's own capture function.

```typescript
import { betaZodTool } from "@anthropic-ai/sdk/helpers/beta/zod";
import { z } from "zod";

const screenshotTool = betaZodTool({
  name: "take_screenshot",
  inputSchema: z.object({ url: z.string() }),
  description: "Take a screenshot of a webpage",
  run: async (input) => {
    const result = await takeScreenshot(input.url);
    return [
      {
        type: "image",
        source: { type: "base64", data: result.screenshot, media_type: "image/png" }
      }
    ];
  }
});
```